Launching `--resume` from inside a worktree is restricted in Claude Code when that worktree isn't one Claude Code created with git under `.claude/worktrees/`. A worktree is a separate working directory for a session. Claude Code re-enters such a worktree only if it can vouch for it from where you launched. It declines in three cases: a worktree that is its own repository, a worktree without git metadata, and a launch from a subdirectory of a worktree you created with `git worktree add`. Launch those from the main checkout.